Samir looks after Claude Code plugins for a game studio. One plugin demands a certain version range of another, and he has been wondering whether the dependency can still move forward on its own. He also keeps a list of plugin catalogs that are barred, some written as patterns for hosts and paths, and he wants to be sure the patterns work.

Claude Code 2.1.119 covers both matters. A plugin pinned by another plugin's version constraint now auto-updates to the highest satisfying git tag, meaning the highest tagged version that the constraint still permits.

The second change was a security fix. The `blockedMarketplaces` setting, which lists blocked plugin marketplaces, now correctly enforces `hostPattern` and `pathPattern` entries. Since Samir's list relies on those entry types, the studio's machines need 2.1.119 or later for correct enforcement.